# Code review: a bash cleanup script for Message Batches on Claude Platform on AWS

A team moved its cleanup job to Claude Platform on AWS. The job removes finished batches with the Delete a Message Batch endpoint of the Message Batches API. The submitted command was:

```bash
curl https://aws-external-anthropic.$AWS_REGION.api.aws/v1/messages/batches/$MESSAGE_BATCH_ID \
    -X DELETE \
    -H 'anthropic-version: 2026-10-21' \
    -H "Authorization: Bearer $ANTHROPIC_API_KEY"
```

**Comment 1: authentication.** The host is right for AWS, but the API key bearer line belongs to the direct Claude API command. The AWS form of this call is signed with SigV4 and uses `--aws-sigv4`, `--user` and an `x-amz-security-token` header.

**Comment 2: headers.** The endpoint lists `anthropic-version` (string), `anthropic-beta` (array of AnthropicBeta values) and `anthropic-workspace-id` (string), all marked optional. The standard AWS command includes `anthropic-workspace-id`, so please add it. It sends no `anthropic-beta` header.

Suggested replacement:

```bash
curl https://aws-external-anthropic.$AWS_REGION.api.aws/v1/messages/batches/$MESSAGE_BATCH_ID \
    -X DELETE \
    -H 'anthropic-version: 2026-10-21' \
    --aws-sigv4 "aws:amz:$AWS_REGION:aws-external-anthropic" \
    --user "$AWS_ACCESS_KEY_ID:$AWS_SECRET_ACCESS_KEY" \
    -H "x-amz-security-token: $AWS_SESSION_TOKEN" \
    -H "anthropic-workspace-id: $ANTHROPIC_AWS_WORKSPACE_ID"
```

**Comment 3: error handling.** Nothing in the script inspects a failed reply. The beta API reference gives this endpoint two specific error codes, `organization_on_hold` and `claude_code_key_creator_not_member`. Each arrives with HTTP status 400, as the value of `error.details.error_code` in the response body. Record that field, and keep a fallback branch for the general HTTP errors, which every method may also return.

**Comment 4: input.** Feed the script finished batches only. An in-progress batch has to be canceled before it can be deleted.